**Automating PR reviews and issue triage with Claude Code**

Teams that want pull requests reviewed and issues triaged without someone doing it by hand can give that work to Claude Code in CI. Two integrations are recommended for automating these jobs, each named after the CI system it works with: the GitHub Actions integration is one, and the GitLab CI/CD integration is the other.